"Deny rules hold" is a protection in `sec-default`, the security mod built into Claude Code for organizations. Its subject is a person's hooks answering the `tool.check` or `tool.judge` events. It does not reach a call that a mod (a plugin driven by a hooks module) makes for itself through `$.tool.call` or `$.mcp.call`. For those calls the control is a different option, `allowManagedModsOnly`, under which only mods the organization deploys through managed settings and mods built into Claude Code load.